**Our monorepo has a `deploy` skill at the root and another one inside `apps/web`. Does one of them get thrown away?**

No, Claude Code keeps both. A nested skill is one stored in a `.claude/skills/` folder inside a subdirectory, and when its directory name matches another skill's name, the two stay available under different commands:

```text
.claude/skills/deploy/SKILL.md            ->  /deploy
apps/web/.claude/skills/deploy/SKILL.md   ->  /apps/web:deploy
```

Typing `/deploy` runs the root skill. The directory-qualified `/apps/web:deploy` runs the nested skill on its own, and its description names the directory it applies to. If you started Claude Code above `apps/web/`, the nested skill normally loads the first time Claude reads or edits a file there, and until then you can't invoke it by name.